# Per-model line counts and plugin search in Claude Code

Two needs were addressed on June 10, 2026 by Claude Code 2.1.172. Teams collecting OpenTelemetry (OTEL) data could see the model attached to lines-of-code counts, through a new `model` attribute on the metric `claude_code.lines_of_code.count`. Users looking for a particular plugin within a marketplace could search for it, using the search bar added to marketplace browsing in `/plugin`.